**Creating a database row through the Notion API**

Adding a row to a Notion database means creating a page with `POST /pages` and naming the right parent. Rows are owned by a data source, the part of a database that holds a schema and rows, and its ID comes from `data_sources[].id` in the response to `GET /databases/{id}`. For this job, the API reference in the notion-api skill (claude-tag-plugins, from Anthropic) specifies the `data_source_id` parent, which identifies the page as a row:

```json
{"type": "data_source_id", "data_source_id": "..."}
```